**Interactive sign-in** is the **Credential kind** for in-app AWS sign-in, where users of Claude Desktop on 3P (third-party inference) sign in through IAM Identity Center to reach Amazon Bedrock. The administrator fills in these fields:

- **AWS region**, for example `us-west-2`
- **AWS SSO start URL**, such as `https://d-xxxxxxxxxx.awsapps.com/start`
- **AWS SSO region**, such as `us-east-1`
- **AWS SSO account ID**, such as `123456789012`
- **AWS SSO role name**, such as `BedrockInference`

**Bedrock base URL** and **Bedrock service tier** are optional.